**Slurm batch jobs and file changes in Claude Science**

Slurm batch jobs that run in the Claude Science sandbox keep read-only access to your folders on a Linux machine connected with remote control. That stays true after you let code change files, whether you switched **File access** to **Read and write** for every chat on the machine or allowed one folder in one chat. The sandboxed batch jobs can still only read those folders.